**Q: Zoom Video SDK, web. How do I turn my camera on and off, and change to a different one?**

All three actions are methods on the media stream, the object that `client.getMediaStream()` returns once `client.join()` has completed. In the Zoom Video SDK for Web, `startVideo()` starts the user's own camera, `stopVideo()` stops it, and `switchCamera(deviceId)` moves to another camera identified by its device ID. Call each one with `await`.

```javascript
// Start/stop own camera
await stream.startVideo();
await stream.stopVideo();

// Switch camera
await stream.switchCamera(deviceId);
```

In the working example in the Zoom plugin's Video SDK for Web guide, showing the video on the page is a separate step: after `startVideo()`, the app calls `stream.attachVideo()` and appends the returned element to the DOM.